**Q: Starting from an empty `Program.cs`. The goal is to upload a file to Claude and then ask about it. What goes at the top before any of the real logic?**

Four namespaces from Anthropic's C# SDK and a client. Import `Anthropic`, `Anthropic.Core`, `Anthropic.Models.Files` and `Anthropic.Models.Messages`. The third of these is the namespace of the Files API types. Alongside them come the ordinary .NET namespaces for console output, lists and file streams:

```csharp
using System;
using System.Collections.Generic;
using System.IO;
using Anthropic;
using Anthropic.Core;
using Anthropic.Models.Files;
using Anthropic.Models.Messages;

AnthropicClient client = new();
```

That single `AnthropicClient` serves both steps: `client.Files.Upload` stores the file, and `client.Messages.Create` sends the message that references it by ID. Use SDK 12.41.0 or later, where `client.Files` works with no beta header because the Files API is out of beta.